**Q: I sorted my Claude candidates by tier, then by effort, and called that the price ranking. Our finance lead doubts it. Who's right?**

Your finance lead. Half of the sort is sound: within one Claude model tier, cost climbs as effort goes up. The other half isn't guaranteed, because measured cost bands of different tiers can overlap. A low-effort cell on a stronger tier may come in under a higher-effort cell on a weaker tier, since stronger models tend to use fewer tokens per task. So in a grid with tiers as rows and effort as columns, trust cost ordering only along a row. For comparisons between rows, use the cost you measure on your own eval.